Fixing uncovered dimensions of an eval one round at a time is slow when a Claude-powered app is being tuned against that eval. A faster route is to write a small amount of coverage for each missing dimension simultaneously, then apply the whole set together in one round. Ten rounds of the ordinary serial hill-climbing loop would still reach less than this does. The technique is known as a breadth pass, and it is done as a one-shot step.